**`context-1m-2025-08-07`: leave it off both requests**

`context-1m-2025-08-07` is a beta that changes nothing for a Claude model whose context window is 1M tokens. It matters in fallback credit (beta), the Claude Platform feature for retrying a refused request on another model without paying twice to cache the conversation. Redemption expects the same betas on both calls, and this one is not among the exemptions. For such models, send it on neither the request that might be refused nor the retry that redeems the token.